A named owner, a recorded configuration, and instructions for maintaining, recovering and removing the resource: these three things are expected of certain Model Context Protocol (MCP) project resources. Recording configuration allows it to be reviewed and reproduced. The expectation covers resources managed by the MCP Infrastructure Working Group, whose charter states it as one of the group's success criteria.